A toast and speechwriting service refunds a customer's credit whenever Claude's draft is cut off by a safety check. The founder books these refunds as costing nothing, reasoning that an unfinished draft can't be charged for.

On the Claude API, it can. When a safety classifier stops a response partway through a stream, which is called a streaming refusal, the bill covers the input and the output generated up to the stop. A draft halted after three paragraphs costs the full prompt plus those three paragraphs, even though the app discards them.

The service's cost tracking should record streams ending in `stop_reason` `"refusal"` along with the rest. The `message_delta` event that carries the stop reason also includes usage, for example `"usage":{"output_tokens":18}`. This rule concerns refusals that occur partway through a stream; a refusal before any output is a separate pricing case.